**Tella and its connector for Claude**

Tella is a tool for recording and sharing video. The kinds of video it covers include screen recordings, demos, tutorials and talking-head videos, the last being recordings of a person speaking to the camera. Its listing in the Claude marketplace calls it "the easiest way to record and share great-looking videos."

The Tella connector links that product to Claude. It brings a user's entire Tella library into Claude, and the user then works on those videos by describing in plain language what should happen. The marketplace listing sums up the scope in one line: "Edit, polish, and publish your Tella videos by chatting with Claude." Managing the videos is part of the same arrangement.

Much of the everyday work is cutting. A user can ask Claude to trim a clip, or can identify a section to remove by quoting the transcript, which is the written record of what was said in the recording. Silences and filler words can be removed on request. A larger job is also possible: Claude can be asked to tighten a 10-minute recording into a 2-minute cut.

Tella's listing names the intended audience as founders, educators and teams. What these groups share, in the listing's description, is that they record often and want editing "to take minutes, not hours."